Lowercase URLs with no port are the required form when you publish tunnel URLs for a Claude connector whose MCP server is behind an MCP tunnel. The authorization server is routed through the tunnel, and split metadata then carries those URLs. Filling in the values under **Tunnel OAuth configuration** does not replace this work, because the automatic sign-in doesn't use them. The requirement comes from Enterprise Managed Auth, labeled auto-connect in Claude, which lets organizations on Team and Enterprise plans connect their users with no consent screen.